Creating an agent on your own Claude Managed Agents server produces output in a surprising order: a `404` error shows up, and the agent is created after it. The error belongs to a warning in which the `ant` CLI says it `could not determine the organization and workspace`. Self-hosted servers are expected to trigger that message, so it does not signal a failed creation. You see it when you run `ant apply`, as in:

```bash
ant apply --yes quickstart-agent.md
```